Picture a Python service that saved an agent's ID during setup and now needs a Claude Managed Agents session to use that agent. The saved string is enough: it can be passed directly. If the service also stored the version and wants to state it, the value becomes an object with `type` set to `"agent"`, plus `id` and `version`. Both shapes go into the `agent` argument of `client.beta.sessions.create`, and both assume that `agents.create()` already made the agent.

```python
session = client.beta.sessions.create(
    agent={"type": "agent", "id": stored_agent_id, "version": stored_version},
    environment_id=stored_environment_id,
    async_tools={"type": "enabled"},
)
```